# Troubleshooting subagent results in the Claude orchestration-mode example

This entry covers Anthropic's Python example for the Claude API in which `claude-opus-5-6` fans work out to subagents. Each subagent is a nested agent loop, `run_subagent`, that normally ends by calling the custom `report_findings` tool. A normal result is that call's input, serialized with `json.dumps(block.input, indent=2)`. Finished results are saved in a journal, a local JSON file that lets reruns resume.

**The result reads "(subagent hit the turn limit before finishing)".** The loop used all `MAX_SUBAGENT_TURNS` iterations without reaching a report or a final text reply.

**The result is plain text instead of JSON.** The loop repeats the request on a `stop_reason` of `pause_turn` and executes tools on `tool_use`. Every other stop reason makes it join the response's text blocks and return them.

**The text ends with "(warning: subagent response was truncated at max_tokens)".** The stop reason was `max_tokens`, and the loop flagged the text as cut short.

**One subtask shows an error string while the others look fine.** Failure isolation is working as intended. An exception in one subagent is caught and converted to a string, and the run carries on.

**A connection dropped in the middle of a run.** Each subagent request carries `timeout=REQUEST_TIMEOUT_SECONDS`, set to 600 seconds. The affected subagent degrades, and the run as a whole does not stall behind it.

**Stderr shows `[journal] write failed:`.** Saving raised an `OSError`. The message is informational for the current run, because the computed result is returned anyway.

**A rerun repeats work that had finished.** Check the journal file. When it is unreadable (`OSError`) or holds invalid JSON (`json.JSONDecodeError`), it loads as `{}` and offers no recorded results.